A company selling farm equipment has a dealer support tool whose TypeScript code passes one long instruction string to Claude in dozens of places. The maintainer wants that repeated content reused, but assumes every call site must first be rewritten to wrap the string in an array of objects.

With automatic prompt caching in the Claude API, that rewrite is unnecessary. The `cache_control` parameter sits at the top level of the request and caches the last cacheable block, so `system` can remain a plain string.

```typescript
const response = await client.messages.create({
  model: "claude-opus-5-6",
  max_tokens: 16000,
  cache_control: { type: "ephemeral" },
  system: "You are an expert on this large document...",
  messages: [{ role: "user", content: "Summarize the key points" }],
});
```

Each call gains one line. The array form of `system` comes into play with manual cache control, where `cache_control` is attached to a specific text block.